Two platforms supported by Anthropic Sandbox Runtime (srt) need nothing installed beyond the npm package: macOS and Windows. Linux differs, requiring `bubblewrap`, `socat` and `ripgrep`. Having no extra dependencies does not mean having no setup on Windows, where a `windows-install` step must be run once with elevation. What makes Windows self-contained is a helper shipped inside the package for both x64 and arm64, called `srt-win.exe`.